**Moving a library's cataloging helper to Managed Agents**

A public library network is rebuilding its back-office helper on Managed Agents. The old version called the Messages API and listed its packaged shelving rules in `container.skills`. The developer wants to know where those packages go now.

The packages are Agent Skills, bundles of instructions, metadata and optional resources that Claude uses automatically when relevant, and the way to supply them differs by product. Managed Agents offers two routes:

* Attach the skills in the agent's `skills` array.
* Load them from a GitHub repository that is mounted on the session.

The first route is set on the agent, and the second comes through the session's mounted repository. The developer puts the shelving rules in the agent's `skills` array. A branch library that keeps its local-history skills in GitHub mounts that repository on its sessions instead.